A sales-call analytics vendor is wiring up a new client on Amazon Bedrock. An instruction written for Claude Platform refers to a workspace with EFS on, and the developer is unsure what to point her requests at.

EFS is Enterprise Frontier Safeguards, which keeps retained prompts and responses in customer-controlled storage. On Bedrock, the counterpart of that workspace is the end customer's Bedrock project. Each EFS request names the project and its linked user profile. The Anthropic Python SDK's `bedrock-runtime` client calls `InvokeModel`, so the project ID goes in a header:

```python
from anthropic import AnthropicBedrock

client = AnthropicBedrock(aws_region="us-east-1")

message = client.messages.create(
    model="us.anthropic.claude-fable-5-2",
    max_tokens=128,
    messages=[{"role": "user", "content": "Hello"}],
    user_profile_id="uprof_011CZkZCu8hGbp5mYRQgUmz9",
    extra_headers={"X-Amzn-Bedrock-ProjectIdentifier": "proj_abc123def456"},
)
```

The SDK's workspace ID argument doesn't name the project, so she shouldn't put the project ID there.